**A tutoring chat that forgets the early lessons**

Nadia built a writing coach on the Claude API for novelists who work through a manuscript over hours. Late in a session, the coach loses track of character names and plot decisions made near the start. The cause is that a long-running conversation with Claude can exceed the context limit, the amount of text that fits in a request, and important information gets lost.

The Claude Cookbook recipe "Session memory compaction", published January 16, 2026, deals with this problem. Session memory is a structured summary of the conversation that preserves what is needed to continue the work, and managing it is critical for continuity and quality. Creative writing tools like Nadia's are one kind of app the recipe names, alongside coding assistants and customer service agents. Its examples use Python with the Anthropic SDK and `claude-sonnet-4-6`.